**Q: CMEK org. Can we use remote control to hook our cluster up to Claude Science? And Auto-review?**

Neither is available. In organizations that use customer-managed encryption keys (CMEK), Claude Science can't use remote control, which is one of the ways to connect a server, lab machine, or cluster. Auto-review isn't available in these organizations either.

For the cluster, SSH is the route to look at. An Owner can let members run Claude Science code over SSH and on their own computers, unless the key covers only some workspaces. That code runs only when members send messages from the Claude desktop app on their computer, not from the web or a phone.